Content Quality Rule 13 of the S&P Global tear-sheet skill (GitHub repository anthropics/financial-services) states that synthesis sections are the differentiator. It names four: Strategic Fit Analysis, Integration Considerations, Conversation Starters and Business Overview paragraphs, and says these are where the tear sheet earns its value. According to the rule, such sections require analytical reasoning that connects data points into a narrative, and "listing company names without context is not synthesis."